**Q: Claude for Financial Advisors, CAISey onboarding demo: is the answer paraphrased or verbatim? Anything dropped?**

The plugin's CAIS onboarding rules tell Claude to show the example answer in CAISey's words, so the new advisor reads what CAIS's assistant actually said about interval funds and their repurchase windows. Two things are left out of the display. One is the list of follow-up topics that CAISey offers. The other is any line about how the information may be used. These rules cover the example shown during onboarding, once CAIS is connected.